Anthropic's clinical-trial-protocol skill (anthropics/life-sciences repository) gives serious adverse events and adverse events leading to discontinuation a separate table each in its safety analyses. Deaths get individual listings with narratives covering cause, relationship to the intervention and timing relative to last dose. Laboratory data appear as shift tables from baseline CTCAE grade to worst post-baseline grade for hemoglobin, ANC, platelets, creatinine, ALT, AST and bilirubin. Potentially Clinically Significant (PCS) values have defined thresholds, for example hemoglobin <8 g/dL, ANC <1.0 × 10^9/L or ALT >3× ULN.